Grace leads a logistics team whose company buys its AI services through Microsoft's platform. Her backend is written in Go, and she asks whether Anthropic's own library can reach Claude there or whether the team must write HTTP calls by hand.

Version 1.74.0 (2026-09-18) of the Anthropic Go SDK added a client for Claude on Microsoft Foundry. On that version or a later one, her developers can use the SDK's Foundry client instead of a hand-written layer.

A second change in 1.74.0 concerns teams that use the SDK's environments support. The release let `HandleItem` continue a lease that another process had already started. A design in which one process starts the lease and a different process calls `HandleItem` for it therefore needs 1.74.0 at minimum. Both additions shipped together, so a single upgrade gives Grace's team both.